A language-tutoring app reads Claude's replies with a small home-made reader that expects lines beginning with `event:` and `data:`. It worked against the Claude API. After the team points it at Amazon Bedrock's `bedrock-runtime` endpoint, the reader no longer makes sense of what it receives, and someone suspects the chosen model can't stream there.

The model isn't the limit. The `bedrock-runtime` endpoint supports Messages API streaming for all Claude models. However, it does not stream plain server-sent events (SSE), the format that the Claude API uses when a request sets `"stream": true`:

```sse
event: content_block_delta
data: {"type":"content_block_delta","index":0,"delta":{"type":"text_delta","text":"I'll check"}}
```

A reader written for lines like these is built on an assumption that doesn't hold on `bedrock-runtime`. The tutoring app can still stream from that endpoint, but its plain SSE reader is the part that has to change.